# Pull request discussion: "Drop refuted findings before returning them"

**Context.** The repository adapts Anthropic's Python orchestration mode example for the Claude API, with `claude-opus-5-6` as orchestrator. Its `run_workflow` function runs subtasks as parallel subagents, then has verifier agents check them.

**Author:** The tool result is long. I want to delete every finding whose verdict starts with `refuted:`.

**Reviewer:** Look at how that verdict is produced first. The verifier receives the original subtask and its result, with these instructions:

```python
"Adversarially verify the subagent result below: try to REFUTE it. Re-derive the "
"claims yourself with bash rather than trusting the result, and look for evidence "
"that contradicts them. Default to refuted if uncertain. Call report_findings with "
"summary 'refuted: <why>' or 'confirmed: <why>', citing the file:line or command "
"output that decided it.\n\n"
```

Since doubt defaults to refuted, the label can mean "disproved" or only "could not confirm". The cited reason is what lets a reader tell those apart.

**Author:** So who makes that call?

**Reviewer:** The orchestrating model. The original code filters nothing. It joins everything into one string, where each `[agent N: task]` block is followed by its `[verify N]` block, so a finding and its verdict are weighed side by side.

**Author:** Would filtering at least save agent runs?

**Reviewer:** No. By that point both waves are finished. A single `ThreadPoolExecutor(max_workers=MAX_CONCURRENT)` completes all the subtasks, and only then starts one verifier for each, so N accepted subtasks have already dispatched N plus N prompts. Note too that verifiers run their bash commands unsandboxed on the local machine, several in parallel, so sandboxing is needed before this goes beyond local experiments.

**Outcome:** closed without merging.